**Revoke API Key (Claude API)**

Revoke API Key is the Claude API Organization endpoint that turns an API key off for good. Revocation can't be undone. This separates it from Disable API Key (`POST /v1/organizations/api_keys/{api_key_id}/disable`), which only keeps a key off until it's enabled again. The key to revoke is identified by `api_key_id` in the path:

```
POST /v1/organizations/api_keys/{api_key_id}/revoke
```